**A round changed one of my harness files by mistake and now nothing runs. Can Claude clear the block itself?**

*This was an unattended `/claude-api hillclimb` session, and the edit was tiny.*

No, clearing it is up to you. The eval scaffold has a harness-integrity gate that hashes the runner, nearby lockfiles and the files named in `_state.json.harness_paths`. Once a round edits a listed file, the next run stops with exit code 2 until you have seen the diff and approved it. The gate reacts the same way to an accidental edit as to one proposed by the analyzer subagent.

Approval is recorded with the `--approve-harness` flag. That flag is the user's to run, and an unattended round must never pass it. Review the diff, then run it yourself if you accept the change.